**Reusing an existing tool-call loop**

An application that already watches for `stop_reason: "tool_use"`, executes the requested tool and returns a `tool_result` knows how to handle tools discovered on demand. Take `search_files`, deferred with `defer_loading: true` so that it starts outside the context. When a Claude 4.5 or later model finds and calls it, the Claude API response ends with that same stop reason, and the application's code performs the file search and reports the result. The discovery step before the call is the work of the tool search tool.